A blank message from an MCP App gets refused by Claude, and a message that mixes in some other type of block runs the risk of refusal too. The two cases differ in strength: blankness leads to refusal, while a non-text block can lead to it. To stay within what Claude accepts, an app sends only non-blank blocks shaped like `{ type: "text", text: "Plan three dinners." }` in the `content` field that it passes to `app.sendMessage`.